"Claude for the financial industry," Anthropic's guide, lists four Claude use cases for investment banking and private equity, which it calls illustrative rather than exhaustive. They are pitch book drafting, comps tables and valuations support, CIM (confidential information memorandum) / teaser creation, and LBO (leveraged buyout) model build and analysis. Anthropic says Claude speeds up the drafting, saving analysts hours and reducing deal cycle times.